**Q: Is there something in Beauty Salon CRM by MakeBox that works like a receptionist across all the usual tasks, instead of covering just one?**

There is. The Beauty Salon CRM by MakeBox plugin for Claude includes `salon-front-desk`, described as a front desk manager for a hair, nail, lash or barber salon. Its scope is broad: bookings and free times, missed visits, clients who are due, reviews, offers and posts, and the first days with a new salon are all among the things it handles. The plugin also contains narrower components for single jobs, such as `salon-no-shows` for missed visits and `bring-clients-back` for clients who are due for a visit.